Before a lab meeting, a research assistant charts every cell as a dot, with total reads on one axis and the number of genes found on the other. Most dots follow a rising band, a few stray, and she must explain what this means.

The scverse QC guidelines in the single-cell-rna-qc skill, part of Anthropic's bio-research plugin, describe this counts-vs-genes scatter plot, with points colored by MT%, the percentage of counts from mitochondrial genes. It should show a strong positive correlation, with R² > 0.8 typical, so her rising band is the expected pattern. Points that deviate from the trend may be outliers. The coloring adds a third reading: cells with high MT% often cluster at low counts and low genes, and the guidelines treat high MT% as an indication of cell stress, apoptosis or lysed cells.